Two actions make up everything that `media-erasure` allows: listing `media/` and permanently deleting object versions under that prefix. It is one of seven IAM roles that give Anthropic access to your Amazon S3 bucket in customer-owned storage, where Enterprise Frontier Safeguards (in beta) keeps a workspace's Sealed Safety Data in your own cloud account. The role can do nothing with the bucket's KMS key.